A technical writer who mostly fixes other people's documentation is curious whether small edits to existing text count under a contributor agreement, or only brand-new code. He checks the Individual Contributor License Agreement (CLA) v2.2 in Anthropic's Claude for Financial Advisors repository. It defines a "Contribution" as any original work of authorship, including any modifications or additions to an existing work, that is intentionally submitted to Anthropic for inclusion in, or documentation of, any of the products Anthropic owns or manages. Those products are called the "Work." Two parts of the definition answer him: modifications and additions to existing work are included, and material submitted for documentation of a product is covered alongside material meant for inclusion in it. The submission must also be intentional.